Last week Beatriz, a podcast producer, described an episode plan to her bot. Today she wants the assistant to scroll up the chat, find that message and carry on from it.

The bot of the Telegram plugin for Claude Code can't look back. Telegram's Bot API exposes neither message history nor search, so the bot sees messages only as they arrive, and no `fetch_messages` tool exists. According to the plugin's README, the assistant will ask the user to paste or summarize earlier context when it needs it, so Beatriz can paste the plan into a new message.

The same limit shapes attachments. There is no `download_attachment` tool for historical messages. The plugin downloads photos eagerly, at the moment they arrive, because there is no way to fetch them later.